Amazon Bedrock covers eight models for classifier refusals, which the Messages API returns when a safety check declines a request. By family they are Claude Fable 5.1 and Claude Fable 5, Claude Mythos 5.1 and Claude Mythos 5, Claude Opus 5.5 and Claude Opus 5, Claude Sonnet 5.5, and Claude Haiku 5.5. The status is Available. No 5.2 or 5.6 model is among them. Amazon Bedrock (bedrock-runtime) is a different platform with its own list.